`repository`, `repository_owner` and `ref` are among the claims that a GitHub Actions identity token carries in addition to `iss`, `sub` and `aud`. Others include `sha`, `workflow`, `actor` and `event_name`. Together they describe the workflow run, and an Anthropic federation rule matches against them to decide which runs can authenticate to the Claude API through Workload Identity Federation. A push to main might produce these values:

```json
{
  "repository": "your-org/your-repo",
  "repository_owner": "your-org",
  "ref": "refs/heads/main",
  "sha": "abc123...",
  "workflow": "CI",
  "actor": "octocat",
  "event_name": "push"
}
```